# Spot the Bug: Three Cloud Setups for the Anthropic Terraform Provider

Each setup below uses the beta `anthropics/anthropic` provider and contains a mistake. Assume that every variable is declared.

**Setup 1: Claude Models on Google Cloud (Anthropic managed)**

```hcl
provider "anthropic" {
  platform             = "google_cloud"
  google_cloud_project = var.google_cloud_project
  organization_id      = var.organization_id
}
```

*Answer.* There are two faults. This platform takes `platform = "google_cloud"`, `google_cloud_project` and `workspace_id`, and the third is absent. `organization_id` must also go, because the provider refuses it here.

**Setup 2: Claude Platform on AWS**

```hcl
provider "anthropic" {
  platform       = "aws"
  aws_region     = var.aws_region
  aws_account_id = var.aws_account_id
  profile        = var.profile
}
```

*Answer.* Delete `profile` and add `workspace_id`. On both `aws` and `google_cloud`, `profile` is refused along with `organization_id`, the cloud's own credentials replace the Claude API ones, and the set of available resources is smaller. `aws_region` and `aws_account_id` are correct, and they are the two arguments this platform shares with Amazon Bedrock.

**Setup 3: Claude Managed Agents on Amazon Bedrock**

```hcl
provider "anthropic" {
  platform       = "bedrock"
  aws_region     = var.aws_region
  aws_account_id = var.aws_account_id
}
```

The engineer runs Terraform as an IAM user, in a shell where `AWS_BEARER_TOKEN_BEDROCK` is exported.

*Answer.* The block is right and the environment is wrong. The provider stops while `AWS_BEARER_TOKEN_BEDROCK` is set, so unset it. Terraform also has to run as an IAM role rather than an IAM user.